`RUNBOOK.md` is a file included in the `zoom-meeting-sdk-windows` skill, which is part of the partner-built Zoom plugin in Anthropic's knowledge-work-plugins repository. The skill lists it under the heading Operations and describes it as a "5-minute preflight and debugging checklist." It applies to integrations built on the Zoom Windows Meeting SDK, the native C++ SDK that embeds Zoom meetings in Windows desktop applications.